**`mcp_resource_to_file` in the Anthropic Python SDK**

`mcp_resource_to_file(resource)` converts a Model Context Protocol (MCP) resource into a file object for upload. It is imported from `anthropic.lib.tools.mcp`, the module of client-side helpers for developers running their own MCP client. Its output is passed as the `file` argument of `client.files.upload`, and the uploaded file's ID is available as `uploaded.id`. In this snippet `client` is an `AsyncAnthropic()` instance and `mcp_client` is an initialized `ClientSession`.

```python
from anthropic.lib.tools.mcp import mcp_resource_to_file

file_resource = await mcp_client.read_resource(
    uri="file:///path/to/data.json",
)
uploaded = await client.files.upload(
    file=mcp_resource_to_file(file_resource),
)
print(uploaded.id)
```